`dialogExpiry` is a Claude Code setting that puts a deadline on certain dialogs. It covers the dialogs that Claude Code forwards to a remote client, such as a Remote Control or SDK host, and the approval dialog for a held cross-session message. The key requires Claude Code v2.1.224 or later. Permission prompts and `AskUserQuestion` questions are exceptions: they use their own flows, so this deadline doesn't apply to them.

```json
{
  "dialogExpiry": "10m"
}
```